Turning a Zoom authorization code into an `access_token` and a `refresh_token` takes one POST request. The request carries the app's client credentials, the grant type `authorization_code`, the code and the redirect URI, and the two tokens that come back should be saved. In the Zoom plugin's OAuth setup guide for Zoom MCP, the request goes to Zoom's token endpoint:

```bash
curl -X POST https://zoom.us/oauth/token \
  -u "CLIENT_ID:CLIENT_SECRET" \
  -d "grant_type=authorization_code&code=CODE&redirect_uri=REDIRECT_URI"
```